Moving faster and handing agents greater agency and access becomes possible, by Rahul Sengottuvelu's account, when many safeguards are stacked at different levels. The Ramp CTO offered this answer after Boris Cherny asked on Office Hours how the company makes sure its agents have the right guardrails. Throughout the stack, he said, the model is supplied with what it needs and nothing beyond that, and Ramp has built a lot of layers of defense to back this up.